**Our reporting flow has Claude write a Word document and then produce a PDF. Is that two API calls, or can a single Messages request use more than one Agent Skill?**

One request can carry both. Skills listed in the `container` parameter compose together, and combining them is the recommended approach when a task crosses document types or domains. Word report generation followed by PDF export is a typical fit. So is Excel data analysis that feeds a PowerPoint presentation, or a custom Skill holding your domain logic paired with a document-generation Skill.

Keep the list to what the task needs. Skills that are included but never used have a performance impact, so a Word-to-PDF job shouldn't also load the Excel Skill out of habit. The request also needs the code execution tool.